If Claude asks for several tools in one turn, an approval check written in Go can be invoked more than once at the same time. Code that assumes calls arrive one after another is not safe here; the check has to tolerate parallel use. The cause is the Claude API Go SDK's beta `BetaToolRunner`, which runs one turn's handlers concurrently, including any approval gate that a handler places before its work.